A brewery's build server runs plain shell scripts, and its maintainer wants Claude to word the weekly tap-list announcement without installing an SDK. cURL can call a global endpoint, which routes dynamically for maximum availability, on Amazon Bedrock's `bedrock-runtime` directly:

```bash
curl https://bedrock-runtime.us-west-2.amazonaws.com/model/global.anthropic.claude-opus-5-6/invoke \
  --aws-sigv4 "aws:amz:us-west-2:bedrock" \
  -u "$AWS_ACCESS_KEY_ID:$AWS_SECRET_ACCESS_KEY" \
  -H "x-amz-security-token: $AWS_SESSION_TOKEN" \
  -H "content-type: application/json" \
  -d '{
    "anthropic_version": "bedrock-2023-05-31",
    "max_tokens": 1024,
    "messages": [{"role": "user", "content": "Announce our new amber ale."}]
  }'
```

The model ID, `global.anthropic.claude-opus-5-6`, sits in the URL path ahead of `/invoke`, and its `global.` prefix picks the global endpoint. The `--aws-sigv4` option names the region and service, `-u` passes the access key ID and secret key, and the session token travels in the `x-amz-security-token` header. The JSON body holds `anthropic_version` set to `bedrock-2023-05-31`, along with `max_tokens` and `messages`.